**Is there an interceptor or hook mechanism in Anthropic's Rust client? I'm used to wrapping HTTP calls that way in other stacks.**

Yes, the Anthropic Rust SDK (in beta) calls it middleware: your own code that runs around each request, with logging as a typical use. Build it from an async closure with `middleware::from_fn()`. The closure receives the `request` and a `next` handle; calling `next.run(request)` passes the request on and gives you the response, which you return when you're done with it. Attach it with the client builder's `middleware()` method:

```rust
let log = middleware::from_fn(async |request, next| {
    let response = next.run(request).await?;
    println!("{}", response.status());
    Ok(response)
});
let client = ClientBuilder::from_env().middleware(log).build()?;
```

This client prints the status of each response.